**Q: Finished Step 4 of the clinical-trial-protocol skill. What now?**

The example summary at the end of Step 4 (operations and statistics) in Anthropic's clinical-trial-protocol skill, from the anthropics/life-sciences repository, lists five next steps in order:

1. Proceed to Step 5 to concatenate all sections into the final protocol.
2. Review the complete protocol after Step 5.
3. Validate the sample size calculation with a biostatistician.
4. Submit to FDA for a Pre-Submission meeting, if applicable.
5. Submit to the IRB (Institutional Review Board) for approval.

The FDA submission is the only item the list marks as conditional.